A classroom math site has an agent session ready, and a teacher has typed a request into a text box. The developer needs to know what shape that text must take to reach the agent.

Claude Managed Agents (beta) exchanges everything between an application and a session, the running agent instance, as events. A user's turn is an event of type `user.message`, whose `content` is a list of blocks. Plain text goes in a block of type `text`. With the Python SDK, an `Anthropic()` client and an existing `session`:

```python
client.beta.sessions.events.send(
    session.id,
    events=[
        {
            "type": "user.message",
            "content": [
                {
                    "type": "text",
                    "text": "Create a Python script that generates the first 20 Fibonacci numbers and saves them to fibonacci.txt",
                },
            ],
        },
    ],
)
```

`events` is a list even for one message. Make this call after opening the session's event stream, where the agent's response arrives.